**Q: Our CI retries any command that exits non-zero. Is that safe for `ant` calls that create resources and use `--transform`?**

Be careful. In the Claude API's `ant` CLI, `--transform` applies a GJSON path to the response. If that path matches nothing in a response body, the command fails: the error and the body go to stderr, stdout stays empty, and the exit code is 1.

By then the request has already been sent. A command that creates or changes a resource still does so, and a retry sends the request again.

```bash
ant beta:agents create --name "My Agent" \
  --model '{id: claude-opus-5-6}' \
  --transform idd --raw-output
```

The misspelled `idd` exits with 1, yet the beta agent gets created. This failure covers commands returning one resource and list commands run with `--format raw`.